slack-messaging and slack-search are the two skills included in the Slack plugin for Claude Code, found in Anthropic's `knowledge-work-plugins` repository. Each skill is a piece of guidance for one kind of Slack work. slack-messaging covers composing well-formatted Slack messages using mrkdwn, the formatting syntax those messages use. slack-search covers searching Slack effectively in order to find messages, files, channels and people.